Customers quoted through Claude for Manufacturing see prices and nothing of how the machine hours were established. That detail belongs to the internal sheet, where every operation lists six things: the rung, meaning how highly its source of hours ranks; the path; the cutting-data basis; setup and run kept apart; a range; and the variance against each other source available. This split between internal evidence and customer-facing price is set by the hours ladder, `hours-ladder.md`, of the plugin's `quote-build` skill from Anthropic.